A teenager gets a practice paper back with a low mark and a row of crosses, and has no idea what to open the textbook to that evening. The Claude case study on Pratham describes this as common in classrooms across India, where assessments tend to tell students their results but not how to improve, and where a grade without explanation can be discouraging. In Pratham's Anytime Testing Machine, Claude's feedback gives learners something specific to work with. In place of a wrong answer with no context, the student receives two things: a concrete explanation of the concept they missed, and a clear direction for what to study next. A teacher reviews that feedback, and can refine it, before the student sees it.